A Skill that keeps failing its tests after repeated updates should be deprecated, while other results have targeted fixes. Steadily poor output is addressed by adding validation steps or rewriting the instructions. Conflicts with neighboring Skills are resolved by narrower descriptions or by merging the overlapping Skills. Falling trigger accuracy is met by revising the description or instructions. This mapping is how enterprises use evaluations to make lifecycle decisions about Agent Skills for Claude.